The MCP Scientific Computing Interest Group treats quantities, units and uncertainty as an in-scope topic for the Model Context Protocol (MCP). The topic covers representing physical quantities with units of measure, dimensional information, uncertainty in tool inputs and outputs, and quantity kinds. The stated purpose is to let agents and clients establish guardrails that enforce physical constraints.